**Swapping the demo tools for my own now. Anything about their output that I should copy?**

Copy the habit of labeling. Anthropic's "Build an async tool loop" tutorial for the Claude Messages API ships two stand-ins that you are meant to replace: `run_tests`, a slow tool that runs in the background, and `list_packages`, a quick tool that is answered right away. The output of `run_tests` begins with the name of the package that it tested.

Have your own tools repeat whatever identifies the work in the same manner, and do it in error output as well. A tool that generates reports, for instance, could begin both its success text and its failure text with the report's name.